`previous_value` and `current_value` are optional, nullable booleans on the Compliance API activity `claude_insights_attribution_setting_updated`, which tracks the organization setting that allows Smart Reports to be opened with findings attributed to identified members. `previous_value` holds the setting immediately before the write, and `current_value` holds it immediately after. Because every write is recorded, the two match when an admin wrote the value already in place, as in this fragment:

```json
{
  "type": "claude_insights_attribution_setting_updated",
  "previous_value": true,
  "current_value": true
}
```